`/law-student:cold-start-interview`, the setup skill of the law-student plugin in Anthropic's claude-for-legal repository, checks captured answers before writing the profile. For specifics that changed between parts of the interview, such as professor names, class abbreviations and dates, it tells Claude to confirm the final values. For skipped gaps, such as a class with no exam format captured or a bar jurisdiction with no target date, it tells Claude to offer to fill them now instead of leaving them for a later `--redo` run.